A yoga studio owner bills members through Stripe and does not want to miss a large declined payment or a contested charge. He asks what Claude's business overview will catch.

When Stripe is connected, the business-pulse skill in Anthropic's Small Business plugin reads three things from it for the Revenue & Sales section. Revenue comes from Stripe's `list_invoices`, counting paid invoices in the reporting window. Failed payments come from a Stripe API read of charges or payment intents, and the skill flags any failed charge in the window over 200 in the business's currency. Disputes come from a Stripe API read of disputes.

The dispute rule has no amount attached: any dispute opened in the window goes to the pulse's watch list, named. A small contested charge at the studio would therefore appear on the watch list.